A list of separate questions can go to the Claude API together as one Message Batch. In Ruby, turn every question into a hash that pairs an identifier of your choosing (`custom_id`) with the usual message settings (`params`). Then hand the array to `client.messages.batches.create` as `requests:`. The model, token limit and messages sit inside `params`, one level below the identifier.

```ruby
topics = ["tides", "glaciers"]
requests = topics.map do |topic|
  {
    custom_id: topic,
    params: {
      model: :"claude-opus-5-6",
      max_tokens: 16000,
      messages: [{ role: "user", content: "Explain #{topic}" }]
    }
  }
end
batch = client.messages.batches.create(requests: requests)
```